Before letting many agents translate files in parallel, a tech lead wants to test whether his written translation rules are any good. He has no idea how many holes to expect.

The Claude Code Migration Kit tests its rulebook in Step 2 with a bakeoff: one translator follows the rulebook, a second native translator works in quarantine, and the two results are compared. In Run 1 (toml 0.10.2, Python to TypeScript, 2026-06-10), the run notes count 14 material differences. The rulebook was right in 9, the native translation was right in 2, both were defensible in 2, and both were wrong in 1. The bakeoff also flagged 9 rulebook silences, places where the rules said nothing. At the gate, 10 amendments were applied, and the 5 files were then translated against the amended rulebook.